**Q: Our plugin's scan has a reason of `scan_invalid_archive`. Did it find something bad in our files, and should I just run it again?**

It isn't a finding, and rerunning won't help. In the Claude Plugins API (Claude Enterprise only), read `content_scan.status` first. When it is `errored`, `reason` explains why there is no verdict:

- `scan_invalid_archive`: the scan refused or could not process the archive. Change the files and store a new version.
- `scan_did_not_finish`: retry the scan in claude.ai if a retry is offered.
- `scan_unavailable`: read the version again later, then retry in claude.ai if offered.

Contact support if these steps do not help. A null `reason` on an errored scan means that a compliance configuration ruled out the scan. With the `anthropic-beta: ce-plugins-2026-09-01` header, these values use hyphens instead of underscores.